A garden-supply shop has a stock assistant that answers one question and exits. Now the owner wants to type "and the other planter?" and be understood. The developer plans a separate store for the model's earlier reasoning.

That store isn't needed on the Claude API. In a Python agent that uses thinking with tools, `messages` is the list holding the conversation. If the tool loop appends every response whole, the list already contains the earlier thinking blocks, which are the content blocks that carry Claude's reasoning. A follow-up is one more user message on the same list:

```python
messages.append({"role": "user", "content": "And the other planter?"})
```

After that line, the program runs the same tool loop that answered the first question. The model, system prompt, tool definitions and thinking setting passed to `client.messages.create` need no change.